**How to make Claude Sonnet 5.5 answer without thinking first**

Having Claude Sonnet 5.5 respond with no up-front thinking can't be done with `thinking: {"type": "disabled"}`, because the Claude API refuses that value for this model. The value that works is `thinking: {"type": "between_tools"}`, sent with an effort level no higher than `high`. Thinking blocks can still appear in the response: they hold the brief updates that Claude Sonnet 5.5 writes between one tool call and the next.